Eric Pelz, Head of Technology for AI at Asana, said in Anthropic's customer story: "The most effective way to adopt AI across your team is in the context of your existing work and processes." He argued that teams need not redefine how they work from first principles. Instead they can build on how they already collaborate, using AI to remove bottlenecks, add helpful insights, or even preemptively escalate to get support.